**Where terminal Claude Code sends model requests**

To point developers' terminal Claude Code sessions at a particular provider or gateway, an administrator opens the Enterprise Admin Console, goes to **Organization settings > Desktop 3P > Connection**, and fills in **Inference provider** along with the provider-specific fields. Model requests then go to that destination. This behavior doesn't apply when the selected provider is Claude Platform on AWS or Claude Models on Google Cloud (Anthropic managed).